# Design Note: Where the PowerShell Installer Fits in Claude Code Repairs on Windows

Several unrelated Claude Code failures on Windows can be resolved with one command, the PowerShell installer:

```powershell
irm https://claude.ai/install.ps1 | iex
```

What differs is the work that comes before it.

**No preparation: wrong operating system's installer.** The error `'bash' is not recognized as the name of a cmdlet` shows that the macOS/Linux installer was run on Windows. The PowerShell installer replaces it directly.

**An alternative to npm.** When npm's launchers fail with `running scripts is disabled on this system`, the PowerShell installer sidesteps the problem because it installs a binary and not a `.ps1` script. Anyone staying with npm can call `npm.cmd` and `claude.cmd`, which work the same way and fall outside PowerShell's execution policy.

**Cleanup first: a locked download.** For `The process cannot access the file`, shut other PowerShell windows that are running the installer, wait until antivirus scans let go of the file, and delete the downloads folder before running the installer again:

```powershell
Remove-Item -Recurse -Force "$env:USERPROFILE\.claude\downloads"
```

**Fallback: `claude.exe` gone after an update.** Try restoring the newest backup first, and check the outcome with `claude --version`:

```powershell
Get-ChildItem "$env:USERPROFILE\.local\bin\claude.exe.old.*" | Sort-Object Name | Select-Object -Last 1 | Rename-Item -NewName claude.exe
```

Reinstalling is the step to take if no `claude.exe.old.*` file exists or the renamed file still leaves `claude` failing.